Treating the Claude Files API as a backup drive for your own documents will not work, because a file that you uploaded cannot be pulled back down. Only two origins make a file downloadable: the code execution tool and skills. If your file came from one of them, the Anthropic Python SDK (0.124.0 or later) saves it locally in two steps. First request the content by ID, then write the returned object to disk:

```python
result = client.files.download(file_id)
result.write_to_file("output.txt")
```

Here `client` is an `anthropic.Anthropic()` instance and `file_id` identifies the generated file. The two names to remember are `client.files.download` and `write_to_file`.